A text-only reply with no up-front reasoning is what Claude Sonnet 5.5 returns when a tool-free request turns thinking off. The same setting does not strip out progress updates, which continue to arrive as thinking blocks, so parsing code should expect them. The model honors this only when effort is `high` or lower. In the Messages API, the `thinking.type` value that does this for Claude Sonnet 5.5 is `"between_tools"`, shown here in Python:

```python
response = client.messages.create(
    model="claude-sonnet-5-5",
    max_tokens=1024,
    thinking={"type": "between_tools"},
    messages=[{"role": "user", "content": prompt}],
)
```